A podcast producer wants his noisy daily download numbers smoothed, right up to today's figure. He asks whether each point should blend the days on both sides of it, and what happens at the very start, where little history exists.

The graphing skill in the claude-tag-data-viz plugin, from the GitHub repository anthropics/claude-tag-plugins, provides `rolling_mean(values, w)` in its `chartkit` library. The helper is trailing, so each average looks backward from its point. Early points average what exists so far. The skill warns against the both-sides approach, known as centering, in his situation: "Do not center it on data that ends today." His series runs to the present day, so the trailing average is the one the skill directs Claude to use.